**Timeline: The Claude Partner Network and the Claude Certification Program in 2026**

**March 2026.** Anthropic launched the Claude Partner Network alongside a $100 million investment. The company tied the move to its stated goal of being the leader of AI enablement.

**June 2026.** A Services Track was added to help enterprise buyers find the right firms to put Claude to work inside their business.

**July 23, 2026.** Anthropic announced an expansion of the Claude Certification Program. Three new role-based credentials (Claude Certified Associate: Foundations, Claude Certified Developer: Foundations and Claude Certified Architect: Professional) joined the existing Claude Certified Architect: Foundations. The four together were meant to span the full team a customer needs to deploy AI. Anthropic reported that more than 36,000 consultants at more than 1,300 organizations had been certified since the March launch, and that more than 400,000 people had completed Claude training that year through Anthropic Partner Academy, its free training platform for partners.

**October 1.** The July announcement set this date for the next network-wide tier review. Tier standing combines certified practitioners, deployed customers and public customer references. The top tier, Global Premier, requires 1,000 certified practitioners, 100 customers across three regions and 15 public customer endorsements.

**Targets with deadlines, as announced in July.** Persistent expected more than 3,000 Claude certifications by the end of 2026. Ascendion planned to certify its entire 8,000-person engineering team before 2027. Wipro was to certify 10,000 front-line delivery experts within 18 months.

**Other targets, announced without a date.** EPAM was to have more than 10,000 Claude-certified architects, 250 of them specialized forward-deployed engineers. Globant was growing a practice toward 5,000 certified architects, and Fractal targeted 2,000 certified practitioners.